# Troubleshooting performance review drafts in Claude Cowork

**The Human Resources plugin isn't available to me.**
This can happen when an admin manages plugins and the plugin isn't available yet. You can go ahead anyway, because Claude Cowork drafts performance reviews from an ordinary prompt without the plugin.

**The draft has little evidence from an engineer's actual work.**
Check your connectors, which let Cowork work directly with your systems. They are under Customize → Connectors, and their permissions and access are yours to control. Match the gap to the tool:

| Missing from the draft | Connector to check |
|---|---|
| Merged PRs, reviews given, incidents responded to | GitHub |
| Threads where the person led, unblocked a teammate or drove a decision | Slack |
| Projects and epics shipped, cycle outcomes owned | Linear (optional) |

**The review reads like a generic career ladder.**
Give Cowork your organization's own review framework by placing it in the working folder that Cowork points at, and ask for the review in that framework. With it, every draft maps to your levels and your competencies.

**The draft doesn't sound like me, or the sections are arranged differently from what I want.**
Add an example that you like to the working folder. Cowork follows the structure and voice of that example.

**I can't tell which parts need the closest reading.**
Extend the prompt with this phrase:

```text
flag anything you're not confident about
```

The flags show you where to start when you review the draft.